**Case study: a cost-saving instruction rejected without running the eval**

*Token counts here are illustrative.*

A team serves its Claude agent through Bedrock and is hill-climbing for lower cost, which means changing one thing per round and rerunning a fixed eval. The candidate for the next round is a 400-token system prompt addition that discourages a redundant lookup. The predicted saving is 1,500 input tokens per case.

An instruction has its own price, because it travels with each request. The agent makes six requests per case:

```
added:  400 tokens × 6 requests = 2,400 input tokens per case
saved:  1,500 input tokens per case (predicted)
```

With both sides billed as base input, the addition costs more than it is predicted to save. The candidate fails on paper and no round is spent on it. This check, per-request input tokens × requests per case against the predicted saving, applies whenever cost is the goal and the change is prompt text.

Turning tokens into dollars needs the right price list. First-party Claude prices do not substitute for Bedrock's, nor for Vertex or another provider's, so the team looked up the rates of the provider that serves the app. Cached reads cost less than base input, by a ratio that differs by model, so tokens read from cache are priced at their own rate.

The same rates had already fed the loop's budget. That estimate rested on real numbers in four steps: total the token usage over all cases, apply per-token prices to get one pass at one rep, time a real pass, and add a rough, typically small, allowance for each round's analysis turns.